**Folders with Code sessions not imported yet** is a list on the last import screen in Claude Desktop 5.1231.0 and later. On third-party (3P) deployments, it shows the folders that the user still needs to copy to the new device and trust. To recover a missing Code session, the user copies and trusts its folder, imports the same file again, and clicks **Import as my own**. Sessions that ran on an SSH host or in Windows Subsystem for Linux (WSL) are an exception, because they don't move.